**How do I switch off Bash sandboxing in Claude Code for just this repo?**

Run `/sandbox`, and on the **Mode** tab select **No sandbox**. That turns sandboxing off for the project you're in, meaning the folder you started Claude Code in or the git repository that contains it.

You might not see the option. **No sandbox** can be missing when two conditions hold together: your administrator turned on the `allowManagedDomainsOnly` setting, and you turned sandboxing on in your user settings file, `~/.claude/settings.json`. Removing the `sandbox.enabled` key from that file brings the option back, though sandboxing then also turns off in other projects that rely on the file.